**Idle doesn't always mean finished**

Leaving the event loop at the first idle event can abandon a turn that is still in progress. In a Claude Managed Agents session with async tools, two events finish a turn: termination of the session (`session.status_terminated`), or an idle for any reason other than required action. To explain an early stop such as a refusal to the user, a Python client reads `stop_details.type` when the idle event has `stop_details`. The test for an idle that doesn't finish the turn is a `stop_reason.type` equal to `requires_action`.

```python
keep_reading = (
    event.type == "session.status_idle"
    and event.stop_reason.type == "requires_action"
)
```